# Worked example: which memory store does a Bedrock session use?

A developer running Managed Agents (beta) on Amazon Bedrock wants to know whether the session titled "Claim 2291" is still unarchived and which memory store is attached to it. With region and AWS credentials exported, she calls List Sessions:

```bash
curl https://bedrock.$AWS_REGION.amazonaws.com/anthropic/v1/sessions \
    -H 'anthropic-version: 2026-10-21' \
    -H 'anthropic-beta: managed-agents-2026-04-01' \
    --aws-sigv4 "aws:amz:$AWS_REGION:bedrock" \
    --user "$AWS_ACCESS_KEY_ID:$AWS_SECRET_ACCESS_KEY" \
    -H "x-amz-security-token: $AWS_SESSION_TOKEN"
```

The `data` array of the reply contains this item:

```json
{
  "id": "sesn_011CZkZAtmR3yMPDzynEDxu7",
  "agent": {
    "id": "agent_011CZkYpogX7uDKUyvBTophP",
    "version": 1
  },
  "archived_at": null,
  "created_at": "2026-03-15T10:00:00Z",
  "created_by_me": true,
  "resource_arn": null,
  "resources": [
    {
      "id": "sesrsc_011CZkZB2nPq8yVxKdE4wQ1a",
      "memory_store_id": "memstore_01Wf3kQ8tZxB2mVr7HcJ4aNd",
      "type": "memory_store"
    }
  ],
  "status": "idle",
  "title": "Claim 2291",
  "type": "session",
  "updated_at": "2026-03-15T10:00:00Z",
  "usage": {
    "input_tokens": 0,
    "output_tokens": 0
  }
}
```

She reads the state first. The `status` is `"idle"` and `archived_at` is `null`, so the session is not archived. Its creation and last update share the date-time string `"2026-03-15T10:00:00Z"`. Because `resource_arn` is also `null`, the session was created without an ARN. The value `created_by_me: true` tells her that the caller making this request created the session.

Next she looks at `resources`. The single entry has `"type": "memory_store"` and two identifiers that are easy to confuse. The `id` with the `sesrsc_` prefix names the session resource, while `memory_store_id` with the `memstore_` prefix names the store. Her answer is `memstore_01Wf3kQ8tZxB2mVr7HcJ4aNd`.

To find other sessions that attach the same store, she can repeat the call with that value in the `memory_store_id` query parameter. The entry holds nothing beyond those three keys, so for the resource's remaining fields she retrieves the session.